`/access` is a slash command added in Claude Code 2.1.335. It lets a user view the verification programs that their claude.ai account is in. The Cyber Verification Program is one example of such a program. The command is typed by name in Claude Code:

```
/access
```